Filesystem write permissions in Anthropic Sandbox Runtime (srt) can enable privilege escalation attacks when they are overly broad. Three kinds of location are risky to make writable: directories containing executables in `$PATH`, system configuration directories, and user shell configuration files (`.bashrc`, `.zshrc`). Writes there can lead to code execution in different security contexts when other users or system processes access the files. Writable paths are set with `allowWrite` in `~/.srt-settings.json`:

```json
{
  "filesystem": {
    "denyRead": [],
    "allowWrite": ["."],
    "denyWrite": ["~/sensitive-folder"]
  }
}
```